Spend by team, trends and anomalies are the kinds of analytical question that a finance team can raise in Claude about company spending. The answers are produced server-side, and the component that produces them is Payhawk's insights engine. Finance teams reach that engine through the Payhawk plugin, the spend management listing in the Claude marketplace.